**Q: I saw something called Moda in the Claude marketplace. What is it, exactly?**

It is a design plugin for Claude. Its full listed name is "Moda - Slides and Designs," and its page in the Claude marketplace is at claude.com/marketplace/plugins/moda. The tagline on that page reads "Fully editable PowerPoints, Meta ads, motion graphics & social," which names four kinds of output: presentation decks, ads for Meta, animated graphics, and social media content. The word to notice in the tagline is "editable," because the listing presents Moda as a way to get designs whose text and layers can still be changed after Claude makes them. The marketplace page carries an "Add to Claude" button.